Creating a Claude Skill with Claude's help rests mainly on the description that the user supplies, which does most of the work. Three moves carry that description. The user names the format of the output, sets the tone it should have, and pastes one good example. Claude then turns the description into the skill, a packaged approach it applies to matching tasks.